An information security officer at a government contractor is writing a guide for staff on which Claude service fits which category of data. He wants Anthropic's position on the highest federal impact category, on controlled but unclassified material, and on export-controlled defense data.

Anthropic splits these between two services. FIPS 199 High Impact data and most CUI (Controlled Unclassified Information) can be processed in Claude for Government, which is FedRAMP High authorized; FedRAMP is a certification for cloud services. The word "most" belongs in his guide, because Anthropic does not say all CUI qualifies. For data controlled under ITAR (International Traffic in Arms Regulations), Anthropic directs customers to use Claude through Amazon Bedrock in AWS GovCloud (US). His guide can route the first two categories to Claude for Government and ITAR data to Bedrock in GovCloud.